An online conference organizer wants visitors to pick the side session that interests them and to wander back to the main stage whenever they like. Some of her events are webinars, so she asks her developer whether speakers and audience members can be treated separately.

In the Zoom Windows Meeting SDK, these permissions are fields of the `BOOption` settings struct. `IsParticipantCanChooseBO` lets participants self-select a breakout room. It sits alongside `IsParticipantCanReturnToMainSessionAtAnyTime` and `IsAutoMoveAllAssignedParticipantsEnabled`. Webinars have three fields of their own: `IsPanelistCanChooseBO`, `IsAttendeeCanChooseBO` and `IsAttendeeContained`. The Zoom plugin's breakout rooms example sets all six to true and applies them through the host's `IBOCreator` interface.

```cpp
option.IsParticipantCanChooseBO = true;
option.IsParticipantCanReturnToMainSessionAtAnyTime = true;
option.IsAutoMoveAllAssignedParticipantsEnabled = true;

// For webinars
option.IsPanelistCanChooseBO = true;
option.IsAttendeeCanChooseBO = true;
option.IsAttendeeContained = true;

bool success = creator->SetBOOption(option);
```